Claude Mythos Preview appears on just one platform's model list for keep-tail compaction, the Messages API beta (header `compact-2026-09-04`) that condenses early turns and retains recent ones verbatim. Alongside it, that list holds Claude Haiku 5.5; Claude Sonnet 4.6, 5, 5.5 and 5.6; Claude Opus 4.6, 4.7, 4.8, 5, 5.5 and 5.6; Claude Mythos 5, 5.1 and 5.2; and Claude Fable 5, 5.1 and 5.2. The platform with these 18 models is the Claude API.